An operations analyst asks Claude, in one long prompt, to read a supplier report, pull out the figures, compare them with last quarter and draft a memo. The memos come back with skipped figures and conclusions that disagree with each other.

Chaining prompts fits this problem. It means breaking a complex task into smaller subtasks and giving each its own prompt. Reference answers in the Claude Cookbook's retrieval augmented generation guide (July 2, 2024) explained why it helps: each subtask gets Claude's full attention instead of Claude handling everything at once, which improves accuracy and reduces errors and inconsistencies. The guide's recorded run used Claude 3 Haiku for generation and Claude 3.5 Sonnet as judge.

The analyst splits the job into three prompts. One extracts the figures, the next compares them with last quarter, and the last drafts the memo from that comparison.